**How the Claude Messages API reports Python code execution**

A response from the Claude Messages API (`POST /v1/messages`) holds a `content` array of typed blocks. The outcome of the code execution tool appears in a block whose `type` is `code_execution_tool_result`. That block has a `tool_use_id` string and a `content` object, and the `content` object takes one of three shapes.

The first shape, `code_execution_result`, is the ordinary one. It has four fields besides its `type`: `stdout` and `stderr` as strings, `return_code` as a number, and `content`, an array of `code_execution_output` blocks. Each output block carries a `file_id`.

```json
{
  "type": "code_execution_tool_result",
  "tool_use_id": "<tool use id>",
  "content": {
    "type": "code_execution_result",
    "stdout": "42\n",
    "stderr": "",
    "return_code": 0,
    "content": [{"type": "code_execution_output", "file_id": "<file id>"}]
  }
}
```

The second shape, `encrypted_code_execution_result`, replaces the first when the Python code that Claude ran called the web search tool. Standard output then arrives in encrypted form in `encrypted_stdout`, and the block has no `stdout` field. The `stderr` string, the `return_code` number and the `content` array of `code_execution_output` blocks with their `file_id` values are present just as in the ordinary shape.

The third shape, `code_execution_tool_result_error`, reports an error through `error_code`. Four values exist: `invalid_tool_input`, `unavailable`, `too_many_requests` and `execution_time_exceeded`.

Because the outer `type` is the same in all three cases, a client has to read the inner `content.type` before it touches `stdout`, `encrypted_stdout` or `error_code`.